An IT administrator at a furniture retailer is writing an internal note on what each Claude add-on can call. For the accounting one she needs a count of its functions and a quick sense of how they are named.

The Xero plugin for Claude lists 20 tools on its marketplace page, each a named function for reaching Xero data. Nineteen of them begin with the prefix `get_`, such as `get_cash_position`, `get_invoices` and `get_contacts`. The single exception is `show_invoices_summary`. The retrieval-style names match the listing's statement that Claude connects to Xero with read-only access. In her note she can write: 20 tools in total, 19 starting with `get_`, plus `show_invoices_summary`.